Where does the installer get uploaded? A developer at a ceramics studio wants Claude to set firing schedules in the Windows program that came with the kiln, and he has been hunting for a way to send that program to Anthropic.

With computer use on the Claude API, nothing is uploaded for hosting, because Anthropic does not host the environment. Computer use is a client-side tool with a clear split of work. His application provides the desktop, installs the kiln program there, takes the screenshots and executes each click or keystroke that Claude requests. Anthropic processes those screenshots and action requests in real time and does not retain the data.

His project plan therefore needs two items of his own: a sandboxed environment, such as a dedicated virtual machine or container with minimal privileges, and executor code that performs the requested actions.